Options set on the client and options set on a single call arrive already merged when middleware in the Anthropic PHP SDK asks for them. Middleware, the code around each HTTP request, might want this to check a value like `fallbackState`. It should read without writing, since a single object serves all middleware and all retries of that request. The object is an `Anthropic\RequestOptions`, and you receive it by adding an optional third parameter after the request and `$next`:

```php
function (RequestInterface $request, \Closure $next, ?RequestOptions $options = null): ResponseInterface {
    return $next($request);
}
```